# Questions and answers: pausing desktop extensions in Claude Desktop

Desktop extensions are local MCP servers that members install in Claude Desktop. These answers cover **Block all desktop extensions**, a beta control on Enterprise plans that requires Claude Desktop 4.29.0 or later.

**Where do I switch it on?**
In **Organization settings > Connectors**, first enable the allowlist with the **Limit the desktop extensions that your team can install on their desktop.** toggle. Then choose **Block all desktop extensions** and confirm with **Block all** in the **Block all desktop extensions?** dialog.

**How do I go back to an approved set?**
Select **Allow only the extensions on the list** on the same page. The allowlist is your list of permitted extensions, and while it is on, Claude Desktop checks installed extensions against it. Listed extensions that were installed from the directory keep working while Claude Desktop can check them with claude.ai.

**How do I lift the organization's limit completely?**
Switch off the **Limit the desktop extensions that your team can install on their desktop.** toggle. The **Allow any desktop extension?** dialog appears, and you select **Allow any extension**.

**IT also set the device key `isDesktopExtensionEnabled` to `false`. Can I verify it during the block?**
A device key is a setting that a device management tool installs on a computer. The usual test is to quit and reopen Claude Desktop on a managed computer, open the **Extensions** page in **Settings** (https://claude.ai/desktop/settings/desktop/extensions) in a browser there, and look for "Extensions are disabled on this device". While all extensions are blocked, that text shows with or without the key, so generate a diagnostic report instead.